**Question:** My agent opens some enormous log files with the text editor tool in the Claude Messages API. Is there a way to cap how much of a file gets shown on a view?

**Answer:** Yes, if you use the `text_editor_20250728` version. Its entry in the `tools` array takes an optional `max_characters` field, a number or null, that sets the maximum number of characters displayed when viewing a file. The smallest allowed value is 1. Leave the field out and the full file is displayed. The earlier versions, `text_editor_20250124` and `text_editor_20250429`, don't list `max_characters` among their fields, so `text_editor_20250728` is the version to declare for this. This entry caps a view at 10,000 characters:

```json
{
  "type": "text_editor_20250728",
  "name": "str_replace_based_edit_tool",
  "max_characters": 10000
}
```